An IT administrator gets a ticket from the product team: they found a Claude marketplace plugin for their portfolio planning tool and want to know what has to be in place before it works. The plugin is Dragonboat, and its listing states the prerequisite directly: it requires a Dragonboat account with MCP (Model Context Protocol) enabled. An account alone does not meet that requirement; MCP has to be turned on for it. The access address follows a pattern built on the account name:

```
<your-account>.dragonboat.io/mcp
```

The administrator replaces `<your-account>` with the company's own Dragonboat account, confirms that MCP is enabled on that account, and then tells the team they can use Add to Claude on the plugin's page at claude.com/marketplace/plugins/dragonboat.